**`unstable_v2_prompt()`**

`unstable_v2_prompt()` is a one-shot convenience function for single-turn queries in the TypeScript Agent SDK's V2 session API. It accepts a prompt string and an options object with `model`, plus additional supported options, and returns a promise that resolves to an `SDKResultMessage`.

```typescript
function unstable_v2_prompt(
  prompt: string,
  options: {
    model: string;
    // Additional options supported
  }
): Promise<SDKResultMessage>;
```

Agent SDK 0.2.x is the last version line that includes it. The function was removed in 0.3.142, where `query()` handles the same single-prompt case.